# Briefing for a Project Glasswing team starting on Claude Mythos 5.1

**Access.** Claude Mythos 5.1, with the model ID `claude-mythos-5-1`, launched on September 1, 2026 for Project Glasswing participants. It came with a retention condition: 30-day data retention is required, and the model isn't available under zero data retention unless Anthropic expressly authorizes it.

**Budget.** The launch price was $10 / $50 USD per million tokens (MTok), equal to Claude Fable 5.1 and to the earlier Claude Fable 5. Reads from the prompt cache were cut to $0.25 USD per MTok, which is 0.025x the base input price, while cache writes were unchanged. Reading 2 million cached tokens therefore costs $0.50. The rate applies to Claude Mythos 5.1 and Claude Fable 5.1. Cache read prices differ by model, so an estimate for any other model needs that model's own figure.

**Showing progress to operators.** Claude Mythos 5.1 writes short progress updates between tool calls, as do Claude Fable 5.1 and Claude Fable 5. A beta released on September 1, 2026 returns them as text. Send the `thinking-display-updates-2026-08-18` header and set `thinking.display` to its third value, `"updates"`. A dashboard should expect at most one `thinking` block before a tool call. The option does not reveal reasoning, which comes back with an empty `thinking` field, as it does under `"omitted"`.

**Watermark.** From launch, text generated by Claude Mythos 5.1 and Claude Fable 5.1 carried Anthropic's text watermark. The team has nothing to configure, because marking requires no changes to requests or to response handling.